Can an organization under HIPAA send Claude API trace data to its own observability platform? It can export metadata. Prompts and responses are another matter: a HIPAA data-handling restriction with Anthropic might be why spans lack them even on a destination (a registered OTLP endpoint) set to **Full content**. For OpenTelemetry API tracing as a feature, the HIPAA status is "Not eligible".